What should an unattended Claude Managed Agents run do when a tool call is paused for approval? With no person watching, the application's event-stream loop, which is responsible for responding to paused calls, should answer `deny`. Approving everything with a blanket `allow` is never the right handling. Pauses of this kind can arise when tools are configured with the `auto` permission policy, written in a Python tool configuration as `"permission_policy": {"type": "auto"}`.